A podcast-hosting company's developer multiplies every prompt token of her coding agent by the full input price, then wonders whether Anthropic's SWE-bench Pro cost figures were calculated in the same way. They were not.

Anthropic priced the runs on its SWE-bench Pro subset the way a customer's organization is metered on Claude Platform with prompt caching, the feature for reusing repeated context. For each request, the prior prompt counts as a cache read, and the tokens that are new in that request count as a 5-minute cache write. The counts came from the runs' own usage records and were checked against a customer ledger. Claude Fable 5.2's costs are estimates, since that metering was applied to attempt totals.

To build a comparable estimate, she splits each request into prior and new tokens and applies the chosen model's own rates, because cache-read prices differ by model.